**Pre-launch checklist: output settings for a new agent on the Claude API**

Work through these items before an agentic workload goes live.

1. **Look up the target model first.** Open its section in the Effort parameter documentation. When that section recommends a `max_tokens` value, use it in place of the general figure in item 2.

2. **Otherwise begin at 64,000.** This is the recommended `max_tokens` for agentic work, and it is also the published starting point when effort is `xhigh` or `max`. The relevant request fields look like this, provided the model accepts that effort level with the `thinking` setting you send:

```json
{
  "max_tokens": 64000,
  "output_config": { "effort": "xhigh" }
}
```

3. **Decide whether a truncated attempt is expensive.** If losing even one attempt is costly, go higher than 64,000. The ceiling is the model's maximum output.

4. **Enable streaming.** Responses with a cap of 64,000 tokens or more should be streamed.

5. **Handle truncation as failure.** The value of `max_tokens` is invisible to Claude, which cannot plan its answer to fit. Reaching the cap ends the response mid-thought and returns `stop_reason: "max_tokens"`. Record that attempt as failed, and make sure the retry logic does not resend it with the identical cap.

6. **Verify any `thinking` change against the model.** The `thinking` configuration governs the model's reasoning before it answers. Disabling it, or assigning it a token budget, can look like an easy saving, but some current Claude models reject those configurations with a 400 error. Confirm what your model accepts before merging such a change.